**Q: If I switch git branches halfway through a Claude Code conversation, does the chat reset? And is Claude stuck looking at the old branch's files?**

Neither happens. In Claude Code, Claude sees the files of whichever branch is current. Once you switch branches, Claude sees the files of the new branch, and your conversation history stays the same as it was.

The session is tied to your directory, so changing branches inside that directory leaves you in the same conversation. If you want separate conversations running in parallel on different branches, use git worktrees, which create a separate directory for each branch.